**A 400 error from a blank setting**

Dele's script for listing Claude activity started returning 400 errors after a configuration cleanup left one variable blank. That variable filled the `anthropic-version` header, which selects the version of the Claude API.

The Compliance API endpoint `GET /v1/compliance/activities` requires that header, when sent, to hold an available version. Any other value returns a 400 error, and an empty string counts as another value. The fix is to send a valid version on every request:

```http
GET /v1/compliance/activities
anthropic-version: 2023-06-01
x-api-key: {api_key}
```

Deleting the header would also clear the error here, because this endpoint treats an omitted header as version `2023-06-01`. That shortcut is fragile, though: some other Compliance API endpoints return a 400 error when the header is missing, so shared client code should always set it.